**Reasoning content that arrives in a Claude API response**

Code that handles Claude API responses may find more than the answer text when Claude reasons before replying. The extra content involves summaries of the reasoning as well as signatures. It can reach the application through streaming, and it can travel in the other direction when the application returns it to the API in a later request. This content comes in two named kinds: thinking blocks and redacted thinking blocks.